# Annotated script: the conditions attached to two Claude Managed Agents calls (Python)

The Python SDK script below creates a cloud environment, which defines the sandbox where an agent runs, and then starts a session in it. `client` is an SDK client and `agent` is an agent created earlier.

```python
environment = client.beta.environments.create(
    name="python-dev",
    config={
        "type": "cloud",
        "networking": {"type": "limited", "allow_package_managers": True},
    },
)

session = client.beta.sessions.create(
    agent=agent.id,
    environment_id=environment.id,
)
```

**Note 1: `client.beta`.** Both methods sit under the `beta` namespace. Cloud sandboxes in Claude Managed Agents are a beta feature, and that holds on every model the agent might use.

**Note 2: the header.** The beta header required for cloud environments has the value `managed-agents-2026-04-01`. Beta headers exist on Claude Platform so that developers can use experimental features and new model capabilities ahead of their arrival in the standard API.

**Note 3: the resources.** The script works with an environment, a session and an agent. The Managed Agents data-handling status applies to `/v1/environments`, `/v1/sessions` and `/v1/agents`. Calls to these endpoints are not eligible for HIPAA. They are also not eligible for zero data retention (ZDR), apart from self-hosted Managed Agents under Legacy ZDR, which is a different setup from the `"type": "cloud"` configuration here.

**Note 4: networking.** The `limited` mode with `allow_package_managers` set to `True` lets the sandbox reach the package registries and code hosts, and other hosts need an entry in `allowed_hosts`. This setting governs network access. The environment remains a cloud environment with the status described in note 3.